**Q: My patch stops the thinking drops, but it also alters what the model sees. We have no test set. Where do I get one?**

Take it from traffic you already captured. On Claude API models with preserved thinking (Claude Mythos 5.1, for one), you fix lost reasoning by no longer editing sent history, and some of those fixes affect model behavior. Such a fix needs an eval, with safety fixes as the exception. If you have none, pick 20-30 real conversations from your capture and freeze that set. It becomes the basis of a minimal eval: judge each conversation and report the pass rate next to the share of conversations whose thinking broke. Until that eval exists, tag the fix *needs an eval*.